A market researcher wants an agent to work through a job that will take most of an afternoon. She commutes by train, her connection drops often, and she worries that a lost signal will throw away hours of progress.

Claude Managed Agents, Anthropic's suite of APIs for cloud-hosted agents, includes long-running sessions that operate autonomously for hours. Progress and outputs persist even through disconnections, so a dropped connection on her side does not erase what the session has done. The product also provides what Anthropic calls production-grade agents, meaning that secure sandboxing, authentication and tool execution are handled for the developer. Whoever builds her agent does not have to construct those pieces before the first long job can run.